**Q: We've got dozens of channels. I figured Claude Tag's reply mode gets set once on the Slack workspace and every channel inherits it. Is that how it works?**

No, reply mode is not inherited. Only a channel stores one, and no settings level passes one on, so it is always null on a workspace.

The setting says how Claude takes part in the channel. In the Anthropic Terraform provider's `anthropic_beta_claude_tag_slack_channel` data source it appears as `settings.reply_mode`, a read-only nested attribute with four options: `always_awake`, `automatic`, `mention_only` and `thread`.

That makes it unlike `enabled`, `environment_id`, `guest_policy` and `model`, which are decided by the nearest settings level that sets them. For dozens of channels, any stored reply mode is held channel by channel.